A brewery's tasting-notes generator runs on Claude Platform on AWS, and its developer has spent an afternoon filtering AWS Cost Explorer in search of what is driving the spend. Every view leads back to one combined number.

That is how the billing works. Usage is reported to AWS Marketplace in Claude Consumption Units (CCUs), each worth $0.01 USD. The AWS bill shows a single CCU line item, and AWS Cost Explorer shows aggregated CCUs. The tool that fits the question is the Claude Console, which provides a real-time breakdown of costs. On Claude Platform on AWS, the developer gets to the Claude Console through the AWS Console. Cost Explorer remains useful for the overall CCU total.